**Manager wants evidence before we spend time auditing prompts for Claude Opus 5**

*We're coming from Claude Opus 4.8. Has anyone measured the payoff?*

Anthropic did, on a support-desk evaluation covering exactly that migration. Two results are useful for your case. First, leaving the Claude Opus 4.8 prompts as they were raised the cost per ticket on Claude Opus 5, while accuracy did not change. Second, running the prompt audit over those same prompts made Claude Opus 5 cheaper than the unaudited version and more accurate too, by a margin outside the noise. The audit is a single Claude Code command, `/claude-api prompt-audit`, which reports text written for a different model and proposes edits as a diff. These results come from one support-desk evaluation.